Because an illiquid sleeve cannot be traded back into its band, a breach in that part of a household's allocation is not presented to the advisor as an instruction to trade. It is reported instead as a pacing signal. This treatment is written into `templates/drift-analysis.md`, beneath the drift table, in the portfolio-rebalance-review skill of Claude for Financial Advisors, the plugin published by Anthropic.